Caching is switched on for a print shop's order assistant, yet the usage numbers show a full cache write on each Claude API request. The culprit is the first line of the system prompt: "Jobs ahead of this order: 7", recalculated per call.

Claude's prompt cache matches the request from its first byte onward. A value that differs per request, such as a queue position or a timestamp, therefore breaks the match when it sits ahead of the stable prefix, and every request becomes a full write.

Anthropic tested this with a status line of just 25 tokens. At the front of the system prompt, it forced each request to write the whole conversation. Moved to the end of the newest user turn, the same line left the cache read intact. The shop's queue count belongs there, after the last cache breakpoint.